**Q: While tuning a Claude app against its eval, I found an edit that clearly raises the score, but it touches a part of the prompt the owner said to leave alone. Does the better number justify it?**

No. A change that improves the score but violates a stated constraint does not count as an improvement.

At the start of a hill-climbing loop, the repeated cycle of editing the app and re-running the eval, the person who owns the app says what must not be touched. That limit holds through every round, whatever the score does. The same goes for any other constraint they stated, not only off-limits text. Look for gains within the content you are allowed to change.